**Q: One of our Windows machines gets authentication code 16 from the Zoom Meeting SDK, and another gets 4. I'm assuming both mean the network is blocking us?**

Only one of them points at the network. In the list of authentication codes in the Zoom plugin's troubleshooting checklist (Anthropic's knowledge-work-plugins repository), code 4 is `AUTHRET_NETWORKISSUE`, a network connection problem. For that machine, check the firewall, the proxy settings and the internet connection. Code 16 is `AUTHRET_CLIENT_INCOMPATIBLE`, which means the SDK version is incompatible with the Zoom service. The remedy listed for 16 is to update the SDK to the latest version.